**Missing Proceed and Cancel buttons in a narrow terminal**

In Claude Code, the band above the prompt has room for a single mod at a time, and Replay Theater and Token Weather both draw there. That creates a conflict for Blast Radius, the mod that pauses risky shell commands, because it falls back to the band in terminals narrower than about 144 columns. When another mod occupies the band, its buttons may never appear, and the held command ends up refused after 10 minutes. The README's two remedies are widening the terminal so the side pane fits, or switching off the competing mod.